Phase events are the progress signal of a workflow run (an execution of an agent-written program) in Claude Managed Agents (beta). Each names its phase by `workflow_run_phase_id`:

```json
{
  "type": "workflow_run.phase_started",
  "id": "sevt_01def...",
  "workflow_run_id": "wrun_01J8XkN5uT3vHpLqRfWdY2",
  "workflow_run_phase_id": "wrph_01Kd3a1f3",
  "processed_at": "2026-10-09T14:01:46Z"
}
```

That value is an `id` from the `phases` list of `workflow_run.created`, although the API doesn't guarantee the match. Threads can't be used to measure progress by phase, since no event or field ties a thread to a phase.